**The advisor tool as one tool among several**

On Claude Platform, the advisor tool pairs two models within a Messages API request. The executor is the faster, cheaper model that does the work. The advisor is a more capable model that the executor can ask for a plan or a course correction while it generates. The feature is in beta (header `advisor-tool-2026-03-01`) on the Claude API, Claude Platform on AWS, and Claude Models on Google Cloud (Anthropic managed).

The advisor is declared in the same `tools` array as server-side tools and client-side tools. This Python list combines web search, an advisor running Claude Opus 5.6, and a custom shell tool:

```python
tools = [
    {
        "type": "web_search_20250305",
        "name": "web_search",
        "max_uses": 5,
    },
    {
        "type": "advisor_20260301",
        "name": "advisor",
        "model": "claude-opus-5-6",
    },
    {
        "name": "run_bash",
        "description": "Run a bash command",
        "input_schema": {
            "type": "object",
            "properties": {"command": {"type": "string"}},
        },
    },
]
```

Within one turn, the executor may run a search, consult the advisor and request `run_bash`. The plan that comes back can shape which tool the executor picks next.

A call to `run_bash` carries a `command` argument, but a call to the advisor carries nothing. Invoking `advisor()` forwards the conversation history automatically, including the task, each tool call and each result. Search results and shell output already in the transcript therefore reach the advisor without the executor restating them.

You do not write a `description` in the advisor entry above. The tool comes with a built-in one that encourages the executor to call near the beginning of a complex task and whenever it runs into difficulty. Research tasks usually need no prompting beyond that.